# Beginnings, confirmations and endings in Compliance API activity names

Many `org_` activity types returned by the Claude Compliance API (`GET /v1/compliance/activities`) describe one stage of a longer process. The final word of the name usually tells which stage.

**Beginnings.** `org_domain_add_initiated` means that domain verification was initiated. `org_deletion_requested` means that someone requested deletion of the organization. `org_external_storage_created` means that an organization registered a bucket it owns as External Storage. `org_external_key_created` means that a CMEK (customer-managed encryption key) external key config was created. A beginning can also be stopped, as in `org_creation_blocked`, recorded when organization creation was blocked.

**Confirmations.** `org_domain_verified` confirms the domain. `org_external_storage_activated` follows the storage passing verification. `org_external_key_validated` reports that the key config was validated against the customer's KMS (key management service).

**Adjustments.** `org_external_key_updated` covers an updated key config. For organization discoverability, an admin's changes appear as `org_discoverability_enabled`, `org_discoverability_disabled` or `org_discoverability_settings_updated`.

**Endings.** `org_domain_removed`, `org_external_key_deleted` and `org_external_storage_deleted` each record that the named item was removed or deleted. `org_deleted_via_bulk` records that the organization itself was deleted by a bulk operation.

**An in-between state.** `org_external_storage_draining` fits none of these groups. Draining begins when the workspace update or archive that detached the storage leaves no workspace using it. New data stops going to the bucket once the detach takes effect, while existing data remains there until it expires. Deletion of the External Storage is reported by the separate type `org_external_storage_deleted`.